# Test plan: a client for Compliance API local session endpoints

**Under test.** A client that reads `/v1/compliance/apps/sessions/local`, the read-only Compliance API family that returns sessions run on users' machines in Claude Enterprise organizations. Each case gives a condition and the result that the client should treat as correct.

**Case 1: correct credential.** Authenticate with a Compliance Access Key that has the `read:compliance_user_data` scope. Expect sessions to be listed.

**Case 2: Admin API key.** Authenticate with an `sk-ant-admin01-...` key. Expect 403 Forbidden. The remote session family gives the same response, so the error message should tell the operator to switch to a Compliance Access Key.

**Case 3: user filter.** Confirm that the client offers no per-user filter on the local list, because the API has none. Only the remote list can be filtered by user.

**Case 4: zero data retention (ZDR).** For a local session with ZDR in effect, expect two results: it is absent from list results, and the retrieve and messages endpoints return 404 for it. The client should not assume that every 404 is a fault.

**Case 5: capture conditions.** Local capture is tied to the Compliance API being enabled for the organization, and it applies while the user is signed in with a Claude Enterprise account. Test fixtures must meet both conditions before a missing session counts as a failure.

**Case 6: HIPAA readiness enabled.** Expect local sessions from Cowork (`product_surface` value `cowork`) and Claude Code (`claude_code`) only, with every other product's local sessions missing. In such an organization, captured session content is stored for 30 days, so fixtures should be more recent than that.